Anthropic's agreement with the General Services Administration (GSA) gave government agencies 40% off Claude, but the purchasing route mattered at launch. On October 27, 2026, the day it was announced, the discount applied when agencies bought from Anthropic directly. Anthropic said it would also apply to purchases made through cloud providers in the coming months.